**Can Claude turn its view in the Vision Pro simulator to find my app's window?**

*My visionOS window ended up off to the side. I assumed Claude would just look over and check it.*

No, that part is yours. On an Apple Vision Pro simulator in the iOS Simulator pane of Claude Code Desktop (public beta, macOS), Claude can tap and type in your visionOS app, but looking around and moving through the simulated room are beyond what it can do. When the app's window is out of view, use the **Look** or **Move** pad next to the simulator's screen until the window is visible, and then ask Claude to check the app. visionOS testing requires Claude Desktop v18.35363.0 or later.